**Trust warning for Claude Desktop SSH sessions**

SSH sessions in Claude Desktop, which run Claude Code on a remote machine, carry a security warning: connect only to machines that you trust. Someone who has taken over the remote machine can act as you in Claude, and that ability lasts even after you disconnect. During the time that you're connected, the same person can also use some of Claude's tools on your own computer.